A graduate student writing a case study on technology partnerships is puzzled that a company known for sales and service software got involved in designing protections for advanced AI models instead of waiting for a finished product. Meir Amiel, Salesforce's President and Chief Trust and Infrastructure Officer, gave his reason in an interview with Anthropic published on December 18, 2026.

Asked why Salesforce worked with Anthropic on safeguards for frontier models, Amiel pointed to the company's history with customer data. "Our customers have trusted us with their data for more than two decades," he said. "That experience is exactly why we wanted to help think this through with Anthropic rather than wait on the sidelines." The student can cite this as Salesforce's own stated motive: Amiel presents long experience of being trusted with customers' data as the reason to take part in shaping the safeguards.